**Q: Org owner, Claude for Government. Where do I reorder directory group priority?**

You can't do it as an organization owner, because the order cannot be changed at the organization level. A tenant administrator sets the priority of directory groups, the groups your identity provider pushes over SCIM, on the Identity and access page. The order matters because a person in several groups gets Config settings from only one of them: the highest-priority group that has any configuration. If your members are picking up the wrong group's settings, ask a tenant administrator to review the ranking, and keep in mind that reordering can change which group applies to other people as well.